**Deleting an explicit default-workspace membership for a service account**

*Our service account has an explicit membership row on the default workspace. If I delete that row via the Claude API, is the account out of the default workspace entirely?*

It is not. Calling the Delete Service Account Workspace Member endpoint (`DELETE /v1/organizations/workspaces/{workspace_id}/service_accounts/{service_account_id}`) on an explicit default-workspace row makes the service account fall back to the implicit `workspace_user` membership. The explicit row goes away, but the account remains a member of the default workspace.

Sending the DELETE again won't remove what is left. A request against the implicit default-workspace membership returns 200 as a no-op, and that membership persists.